**Building a speaker-labeled transcript from Zoom RTMS**

A summary prompt in the Zoom plugin's RTMS example is fed a full transcript in which every line reads `speaker: text`. The speaker name is taken from `metadata.userName`, the words from `buffer.toString('utf8')`, and a `new Date(timestamp)` value is kept with each segment, although the joined lines do not include it. These pieces are gathered one segment at a time in `client.onTranscriptData`, a callback of the `@zoom/rtms` client.

```javascript
transcripts.push({ speaker: metadata.userName, text: buffer.toString('utf8'), time: new Date(timestamp) });

const fullTranscript = transcripts.map(t => `${t.speaker}: ${t.text}`).join('\n');
```